**On Kubernetes, pausing an agent always resets the retention countdown for its session files, doesn't it?**

Only under one condition. In a Kubernetes deployment of self-hosted Claude Managed Agents, the days counted by the `dispatcher.retentionDays` setting restart from zero only if the dispatcher recorded the agent's pause. Two things determine whether it did. The dispatcher checks every 5 minutes, so a very short pause may fall between checks. It also records a pause only while `dispatcher.retentionDays` is above `0`.

If the pause wasn't recorded, the count doesn't restart, and a session past its idle limit can lose `/workspace` soon after you unpause. An administrator can reset idle time directly by sending each idle or `paused` session an update session request with no changes just before unpausing.